**Q: How do I register my own tool with the `ant` CLI worker in a Managed Agents self-hosted sandbox?**

You can't, because the `ant` CLI worker offers no mechanism for registering a custom tool implementation. A custom tool in Claude Managed Agents (beta) is one that your code runs when the agent emits `agent.custom_tool_use`, answering with `user.custom_tool_result`.

Among the prebuilt workers for self-hosted sandboxes, the one that can serve such tools is the SDK worker. It is called `EnvironmentWorker` and ships in the Python, TypeScript and Go SDKs only. Switch to it, then hand it your tool next to the built-in toolset through its `tools` factory, which Go names `ToolsFunc`.